Lucía gave her research agent a bare list of skill names and descriptions with no explanation. Her planned fix is a two-page essay in the prompt that repeats how each workflow should be done.

An agent that supports Agent Skills needs much less than that. Alongside the skill catalog, which is the list of available skills, Lucía should include a short instruction block telling the model that skills exist and how and when to load them. The wording depends on the activation mechanism her agent supports. If the model reads files, the block tells it to load the `SKILL.md` at the listed location. If there is a dedicated tool such as `activate_skill`, the block tells it to call that tool with the skill's name. The block stays concise, because the skill content itself supplies the detailed instructions once it is loaded.